# Manual WebSocket example in the Zoom plugin's RTMS skill

`manual-websocket.md` is an example file in the RTMS skill of the Zoom plugin, which lives in the `partner-built` folder of the GitHub repository anthropics/knowledge-work-plugins. Titled "Manual WebSocket Implementation", it implements the full Zoom RTMS protocol, which carries meeting audio, video, transcript, chat and screen share over WebSockets, without using the SDK. Three uses are listed for it: languages without SDK support, custom protocol requirements, and learning the underlying protocol.